**Q: I just wrote my first MCP server in Python. Do I have to hook it up to a whole chat app before I can tell whether it works?**

No. The Python MCP SDK includes the MCP Inspector, a built-in tool that runs in your browser and lets you debug and test a Model Context Protocol (MCP) server in real time. It connects to your server directly, so no full application is involved. With your Python environment activated and Node.js 22.19 or later installed, launch it against your server file:

```
mcp dev mcp_server.py
```

Once connected, you can browse the tools your server exposes, run them with inputs you type in, and look at what comes back.